**Q: I figured `read:compliance_user_data` was the broadest Compliance API permission and would include the rest. Is that right?**

No. That scope on its own opens neither the Activity Feed nor organization data. Call `GET /v1/compliance/activities` with a key that holds only that scope, and you get a 403 `permission_error`:

```text
Missing required scopes. Got: ['read:compliance_user_data'] Needed one of: ['read:compliance_activities', 'read:org_audit']
```

The organization-data endpoints reject the key in the same way, naming their own scope:

```text
Missing required scopes. Got: ['read:compliance_user_data'] Needed one of: ['read:compliance_org_data', 'read:org_audit']
```

If your integration needs those reads, create a new Compliance Access Key that includes the missing scopes. The key you have can't gain them, since a Compliance Access Key's scopes are fixed at creation.